**Check before retiring a workspace**

An admin who is about to archive a workspace should first find out whether a Linked billing app (Claude Platform, beta) with linked customers depends on it. If the app's requests with customers' access tokens run there, the archive revokes all OAuth tokens running in that workspace, with no way to undo it. The workspace that must not be archived once any customer has linked is the one set as the app's default workspace.